**Getting schema-conforming JSON from `claude-mythos-preview` and its relatives**

A developer who wants replies that follow a JSON schema can request them from `claude-mythos-preview` as well as from the numbered Mythos models `claude-mythos-5`, `claude-mythos-5-1` and `claude-mythos-5-2`. On the Fable side, the same version numbers are covered: `claude-fable-5`, `claude-fable-5-1` and `claude-fable-5-2`. The Claude feature that all of these models support is structured outputs.